# Design note: a small schema for Claude's computer tool

**Context.** Our application already gives Claude tools by sending tool schemas, which are descriptions of functionality Claude may request. We want to add computer use, in which Claude asks for actions on a computer interface.

**Decision.** We treat computer use as one more tool and keep our existing request and response pattern. Computer use is built on the same foundation as regular tool use and behaves the same way. The only real difference is the tool's job: where our other tools call things like a weather API or a database function, this one controls a computer interface.

**What we send.** Enabling computer use takes a special tool schema that is minimal on our side. It is expanded automatically, behind the scenes, into a detailed specification covering all the computer interaction capabilities Claude needs. We do not author that specification.

The Claude Academy course "Claude with Amazon Bedrock" teaches this with the `computer_20250124` version of the tool. In that version the short schema includes the display size, and the long form it turns into has these properties:

- `action`
- `coordinate`
- `duration`
- `text`

**What we should expect back.** The expanded interface tells Claude which kinds of actions it can perform, so our tool handling has to be ready for requests in four groups: mouse movements and clicks, keyboard input and key combinations, screenshots, and scrolling along with other interface interactions.